**How to Prepare a Web Page for the Zoom Meeting SDK**

These steps apply the web fixes from the Meeting SDK troubleshooting reference in the partner-built Zoom plugin for Claude. Client View and Component View are the two web modes it distinguishes.

1. Fix headers and the container. If a SharedArrayBuffer error appears, missing headers are the possible cause, so add the COOP/COEP headers. If the component does not render, it may be pointed at the wrong container; check the `zoomAppRoot` element.

2. Remove global CSS resets. A rule like `* { margin: 0; }` can leave the toolbar or controls missing. Do not use it, and scope your styles to your own app.

3. Keep the Client View toolbar on screen. When the Zoom UI is larger than the viewport, the toolbar can be cropped or pushed out of view. Fix the root container `#zmmtg-root` to the full viewport and scale it down slightly:

```css
#zmmtg-root {
  position: fixed !important;
  top: 0 !important;
  left: 0 !important;
  right: 0 !important;
  bottom: 0 !important;
  width: 100vw !important;
  height: 100vh !important;
  transform: scale(0.95) !important;
  transform-origin: top center !important;
}
```

4. Hide your app when a Client View meeting starts. These two rules apply while the body carries the `meeting-active` class; the first hides your app and the second turns the background black:

```css
body.meeting-active .your-app { display: none !important; }
body.meeting-active { background: #000 !important; }
```

5. Handle interface changes through supported settings. Before hiding the passcode or invite URL or removing built-in controls, confirm whether you are on Client View or Component View. Reach first for a supported option like Component View's `customize.meetingInfo`, and turn to brittle CSS hacks only if nothing supported exists.